Emails sent, calls made and conversion rates were the sales metrics that one company expected to improve with its Claude-powered sales assistant. The assistant automates the research process so that reps can engage accounts faster. That company is Tome, and its executive Sarin Devraj remarked in Anthropic's customer case study that "Time savings is huge."